An astronomy club's stargazing helper keeps every earlier model reply exactly as OpenAI returned it, including records of declined requests and spoken answers. Before trying Claude, a volunteer starts writing a filter to strip those leftovers from the history.

The filter isn't required for the request to be accepted. In `assistant` messages, Anthropic's OpenAI SDK compatibility layer ignores the `refusal` field, the `audio` field, and content parts of type `refusal`. String `content` and array parts of type `text` are fully supported.

Ignored data contributes nothing to the conversation, though. If an earlier turn's wording exists only in `refusal` and the club wants Claude to read it, the wording should be copied into string content or a `text` part. The rule differs for `user` messages, where an `input_audio` part returns a 400 error.